A `file` block on `anthropic_skill`, the resource in the Anthropic Terraform provider (beta) that publishes a folder of files as a skill, sets `path` plus exactly one of `content` or `source`. The choice determines what state keeps. With `content`, the text written in the configuration is stored in state in plain text. With `source`, a path to a file on disk, state stores only the file's hash.

```hcl
file {
  path   = "my-skill/SKILL.md"
  source = "my-skill/SKILL.md"
}
```